**Q: In the pagination example from Anthropic's mcp-builder Python guide, the next offset is always the current offset plus the page size, right? Even on the last page?**

Not on the last page. In the Python MCP server guide of the mcp-builder skill (anthropics/skills repository), `next_offset` is `offset + len(items)` only while more results remain, and `None` otherwise. The test is the same one behind `has_more`, which is true when `total > offset + len(items)`. Both use the number of items actually returned. The list tool serializes six keys:

```python
response = {
    "total": data["total"],
    "count": len(data["items"]),
    "offset": params.offset,
    "items": data["items"],
    "has_more": data["total"] > params.offset + len(data["items"]),
    "next_offset": params.offset + len(data["items"]) if data["total"] > params.offset + len(data["items"]) else None
}
return json.dumps(response, indent=2)
```